Rafael is porting a cleanup tool from one cloud to two. The version for Claude Platform on AWS already removes agent setups, and he assumed that Google Cloud (Anthropic managed) would need only a new hostname. Then he got stuck on where the workspace goes.

Anthropic's example requests for the beta Delete Environment endpoint place it differently on each platform. On Claude Platform on AWS the workspace is a header:

```bash
-H "anthropic-workspace-id: $ANTHROPIC_AWS_WORKSPACE_ID"
```

On Google Cloud (Anthropic managed), the project and the workspace ID are segments of the URL path:

```
https://claude.googleapis.com/v1/projects/$ANTHROPIC_GOOGLE_CLOUD_PROJECT/locations/global/workspaces/$ANTHROPIC_GOOGLE_CLOUD_WORKSPACE_ID/invoke/v1/environments/$ENVIRONMENT_ID
```

Rafael therefore gives his tool two request builders. The AWS builder uses the path `/v1/environments/$ENVIRONMENT_ID` and adds the header, while the Google Cloud builder assembles the longer path from project, workspace and environment ID.